**Four cost claims about Claude API agents, checked against measured results**

Spend on the Claude API is judged per completed task, and several plausible claims fail by that measure.

**"Fewer tokens in the prefix means a lower bill."** Moving documents behind tools or deferring tool schemas shrinks each request, but the model may then use extra turns to discover what it previously read inline. Anthropic's cookbook tested this by wrapping a manual in a tool. The result only matched the explicit-cache-breakpoint configuration on cost, and it gave up accuracy. An eval has to confirm such a change before it counts as a saving.

**"Clearing old tool results saves money."** Context editing, which clears old tool uses or thinking, is a tool for making room in the context window. Every pass rewrites the cached conversation and so undercuts prompt caching. The run measured for the platform docs spent more with context editing than it saved.

**"Compaction helps every session."** Compaction is the server-side edit that summarizes the conversation and continues. Session length decides its value. The long run measured for the platform docs came out roughly a third cheaper, while the short run saved nothing.

**"The summary comes at no charge."** The summarization call in compaction is billed like any other request. It appears under `usage.iterations`, and a comparison that ignores this field overstates the saving.

These measurements show direction and rough size and are not guarantees. A project establishes its own figures by changing one lever at a time, running its eval, and keeping or reverting the change.